A coding-education platform lets students watch an agent fix a bug, and the instructors want richer commentary in a friendly teaching voice. The developer's prompt for Claude Opus 5 is a list of prohibitions: don't be terse, don't skip steps, don't use jargon. The commentary still isn't in the style they had in mind.

To increase Claude Opus 5's progress narration or change its style, the prompt should explicitly describe what updates should look like and provide examples. Positive examples of the desired communication style tend to be more effective than instructions about what not to do. The developer can replace the prohibitions with a description, such as explaining the reason for each step in plain language, and add a few sample updates written in the instructors' voice.